*Our agent on Claude Fable 5.2 measures context size before every turn. We catch prefix-mismatch errors around the Messages call, but one crashed the agent anyway, and our logs show no `/v1/messages` request for that turn. How?*

Look at the measuring step. Claude's preserved-thinking check verifies that the `system` prompt, `tools` and messages before each replayed `thinking` block are unchanged, and `/v1/messages/count_tokens` runs it too. When `prefix_mismatch_behavior` is `"error"` and the history was edited, a harness that counts first receives the 400 from the counting call, before it ever reaches `/v1/messages`. Your handler wraps the second call, while the failure arrives on the first. Cover the count call as well, and don't simply retry: the same body fails the same way.